The "smell tests" of Anthropic's StockPilot workshop are three quick checks on an agent's design. If a tool returns more than 2k tokens, the workshop says to use code execution instead. If a developer is writing "always do X before Y" in the prompt, that belongs in a skill, meaning instructions the agent reads on demand. If a subagent's output is one number, the workshop's verdict is that it shouldn't be a subagent.